**Two surprises after restricting Claude Tag's Google Cloud reach**

Claude may stop being able to use BigQuery public datasets, yet still succeed at some calls outside your organization, after an admin limits the reach of Claude Tag's Google Cloud identity. The first happens because Google-owned public resources become unavailable until the identity is made eligible for resources in the Google-owned organization. The second happens because Google Cloud blocks just the permissions on its list for the policy's enforcement version, leaving unlisted ones usable. Both are known limits of a Principal Access Boundary policy.